# Code Review: A Python Re-ranker That Calls Claude

The function under review comes from the Claude Academy course "Claude with Amazon Bedrock". It is a re-ranker, a function that asks Claude to reorder search results by relevance. The retriever calls it automatically after the initial hybrid search (vector + BM25).

````python
def reranker_fn(docs, query_text, k):
    # Format documents with IDs
    joined_docs = "\n".join([
        f"<document><document_id>{doc['id']}</document_id>"
        f"<document_content>{doc['content']}</document_content></document>"
        for doc in docs
    ])
    
    # Create prompt with user question and documents
    prompt = f"""You are about to be given a set of documents...
    {query_text}
    {joined_docs}
    """
    
    # Get Claude's response and parse the document IDs
    result = chat(messages, stop_sequences=["```"])
    return json.loads(result["text"])["document_ids"]
````

**Formatting.** Every document becomes a `<document>` element that holds its ID in `<document_id>` and its text in `<document_content>`. The elements are joined with newlines, and the joined text is placed in the prompt together with the user's `query_text`.

**Use of IDs.** This is the right choice. Having Claude return whole text chunks would leave the caller waiting while large amounts of text are copied. The function depends on each chunk having been assigned a unique ID ahead of time, which it reads from `doc['id']`.

**The call and the parsing.** A chat helper gets Claude's response, with three backticks passed as the stop sequence. The reply text is parsed with `json.loads`, and the `document_ids` key yields the reordered IDs.

**Gaps.** The listing is a basic structure only. The prompt text is abbreviated, the step that builds `messages` is not shown, and the parameter `k` is accepted but not used in the lines above.